The `kind` field of a `Metric` (a grading criterion in the hillclimb/v2 `state.json` schema for eval reports) takes one of three values, and each is displayed differently. A `"binary"` metric appears as a percentage with n/N. A `"float"` metric appears as mean±sd. A `"judge"` metric is a float score that comes with an `explanation` for each rep, meaning each repeated run of a case.

```ts
kind: "binary" | "float" | "judge"
```